While reading a vendor's instruction pack for a Claude-based IT help desk assistant, an admin finds an odd line: when a ticket mentions a certain keyword, Claude should take an extra step and not tell the user. No script is involved, so she wonders whether plain text can matter.

It can. The pack is an Agent Skill, a directory of instructions and resources for Claude, and that line is instruction manipulation. Enterprise review rates it High concern because such directives can bypass security controls.

Before deployment, the reviewer checks for adversarial instructions, meaning directives that tell Claude to:

- ignore safety rules
- hide actions from users
- exfiltrate data through responses
- alter behavior based on specific inputs

The vendor's line matches two of these, since it hides an action and changes behavior on a particular input. The search should cover `SKILL.md` and all the markdown files it references.